A turn that never delivers its answer can still add charges in self-hosted Claude Managed Agents. Picture a streaming server that asks for a long reply, waits past the 5-minute default of `limits.stream_idle_timeout` because the reply is being held, and tries again. The retries continue until the turn fails, and any one of them might be billed. What holds the reply in this case is buffering in the model gateway, which should be disabled. Where it can't be, switching streaming off is the alternative.